Two content blocks sit between the opening and closing events of an example Claude Messages API stream in which `claude-opus-5` checks the weather. Following `message_start`, index 0 holds text: it starts, a `ping` passes by, `text_delta` events add the words, and the block stops. Index 1 holds the tool call, whose `input_json_delta` events build the arguments before it stops too. Run tool calls only when the stop reason is `tool_use`. In this stream that value arrives in `message_delta`, just ahead of `message_stop`.